**How to Review an Agent's `web_fetch` Configuration with `anthropic_beta_agents`**

The `anthropic_beta_agents` data source belongs to the Anthropic Terraform provider (`anthropics/anthropic`), which is public beta software for managing an Anthropic organization and Claude Managed Agents resources as code. All attributes below are read-only and sit under `items.tools.agent_toolset_20260401.configs.web_fetch`.

1. **Start with `permission_policy`.** This is the tool's permission policy for tool execution. Its attributes are `auto`, `always_ask` and `always_allow`. The schema shows no nested fields for them, so there is nothing deeper to read.

2. **Check `url_sources.user_input`.** It tells you whether the tool may fetch URLs written in the text of user messages. Null means it was not set, and such URLs are then allowed.

3. **Move to `url_sources.server_tool_results`.** Here you learn whether fetchable URLs come from the results of `web_search`, of `web_fetch`, or of both. An unset value is null and allows both tools' results.

4. **Expect the same four attributes twice.** Both `server_tool_results` and `client_tool_results`, its counterpart for custom tools, contain `all`, `except`, `none` and `only`. Under `client_tool_results`, a `tools` list appears in `except` and in `only`, whereas `all` and `none` contain no fields.

5. **Read `client_tool_results.except.tools` as a list of exclusions.** The tools named in it are those whose results do not contribute fetchable URLs. It holds at least 1 and at most 128 entries, each with a different name. Because an empty list is rejected, "all" is the way to leave out no tool's results.